Prompt caching in Cowork improved for third-party (3P) deployments in Claude Desktop v18.19841.1 (2026-12-01). The improvement covered Bedrock, Vertex AI, Foundry and gateways. The instructions that every task shares began to be cached apart from each task's own instructions, so a new task can reuse the shared ones.